Priya runs IT for a logistics company. Months ago her team put a script on every build laptop through Claude Code managed settings stored on the computer, and the script checks each file change Claude makes. Now the platform team wants a second check pushed from the Enterprise Admin Console, and Priya worries that the new one will silently replace hers.

It won't. A hook is a command that Claude Code runs at an event, such as before a tool call. When the console's JSON sets `hooks` and the computer's managed settings also define hooks, both sets run, in the terminal and in VS Code.

The console's hooks need Claude Code 2.1.336 or later, and the computer must accept the organization's commands. If the computer's managed settings don't name the organization, Claude Code in the terminal and in VS Code ignores the console completely.